**Q: I've never used the clinical trial protocol skill from anthropics/life-sciences, and I'm a little nervous it will start churning out a whole document the moment I call it. What happens first?**

A menu comes first. When the clinical-trial-protocol-skill is invoked, its instructions tell Claude to display a welcome message with three options, then stop and wait for your selection:

1. Research Only, which runs Steps 0-1 (collecting intervention information and researching similar trials and FDA guidance).
2. Full Protocol, which runs Steps 0-5 and produces a complete clinical trial protocol.
3. Exit.

Choosing 1 sets `execution_mode = "research_only"`, and choosing 2 sets `execution_mode = "full_protocol"`. Choosing 3 ends the session with "No problem! Restart the skill anytime to continue."